**New to Claude Code telemetry here. I'm collecting the compaction, subagent, survey and plugin-hook events. Is there anything they all have in common, so I can put them in order?**

There is. The four OpenTelemetry events `claude_code.hook_plugin_metrics`, `claude_code.compaction`, `claude_code.subagent_completed`, and `claude_code.feedback_survey` each include all of Claude Code's standard attributes plus three shared fields:

- `event.name`: the short name without the prefix, so `"hook_plugin_metrics"`, `"compaction"`, `"subagent_completed"`, or `"feedback_survey"`.
- `event.timestamp`: a timestamp in ISO 8601 format.
- `event.sequence`: a counter meant for ordering events.

Keep in mind that `event.sequence` is per process. It orders the events of one Claude Code process and is not a counter shared across your fleet.